**Claude Code 2.1.243: native download size and memory use**

Claude Code 2.1.243 improved native builds in download size and in memory. The binary for native install and auto-update is now zstd-compressed, about 75 MB instead of 340 MB on Linux x64. Native builds also load code on demand instead of keeping the whole bundle resident, which uses roughly 40–70 MB less memory per session.